**Works in staging, missing in production**

A developer of a board-game rules assistant uploaded rulebooks while testing, copied their identifiers into the production config, and now gets this response:

```json
{
  "type": "error",
  "error": {
    "type": "not_found_error",
    "message": "File `file_011CNha8iCJcU1wXNR6q4V8w` not found."
  },
  "request_id": "req_011CQFYcrRp7mCHLDsAYT8Qt"
}
```

This is the Files API's 404 "file not found" error. It covers two cases: the `file_id` doesn't exist, or the caller doesn't have access to it. Files are scoped to the workspace they were uploaded in, so if staging and production use different workspaces, the staging identifiers point to files outside production's workspace. Uploading the rulebooks in the production workspace yields `file_id` values that requests there can reference.

Error-handling code can match on the inner `"type": "not_found_error"` and log the `request_id`.